**Does it cover more than new applications?**

Tomás leads a consulting team that inherited a client's ServiceNow setup. Little of the work is new construction. The team has to extend an existing application, look after several workflows, and maintain an agent that the client built last quarter. He wants to know whether Claude has an add-on meant for that mix or only for starting from scratch.

The Claude marketplace listing for the ServiceNow SDK plugin answers this. It says the plugin "Helps developers build, extend, and manage ServiceNow applications, workflows, and agents using the ServiceNow SDK." By the listing's own description, there are three activities (building, extending, managing) and three kinds of object (applications, workflows, agents). Tomás's backlog falls inside that stated range. The listing names developers as the audience, so he passes its address, claude.com/marketplace/plugins/servicenow-sdk, to his engineers, who can use its "Add to Claude" link.